Art. 6(1)(f) GDPR, cited for legitimate interests, is the legal basis given in one Claude marketplace listing for processing personal data. The interests named are providing and marketing the vendor's services to its users and clients. The personal data in question is business contact data, drawn from a B2B database that the vendor describes as built from publicly available sources. The company making these claims is Leadfeeder.